**Q: I'm new to this. A teammate told me the only way to get a token for managing a federation rule's workspaces in the Claude API is to log in with the `ant` command. Is that true?**

Not quite, since there are two sources. The Claude API endpoints that add, list and remove federation rule workspaces all require an OAuth access token with the `org:admin` scope. One way to get it is the login command your teammate mentioned:

```
ant auth login --scope org:admin
```

The other way is a workload identity federation rule, which can also supply the token. An Admin API key cannot stand in for either one: all three endpoints under `/v1/organizations/federation_rules/{federation_rule_id}/workspaces` refuse Admin API keys.